# Building a `/deploy` skill in Claude Code that only you can start

A skill in Claude Code is a folder under `.claude/skills/` that contains a `SKILL.md` file and any supporting files the skill needs. It runs when someone types `/skill-name`, or when Claude matches the current task to it.

Claude Code also supports single-file commands in `.claude/commands/`, where a prompt saved as `.claude/commands/deploy.md` runs as `/deploy` and can likewise be triggered by you or by Claude. For anything new, a skill is the recommended form, because the folder can bundle reference docs, templates or scripts next to the prompt.

Begin with the folder:

```text
.claude/skills/deploy/
  SKILL.md
  checklist.md
```

Next, decide who may invoke the skill. The default lets both you and Claude do so. For a deployment you may want to be the one who starts it, so add this frontmatter to `SKILL.md`:

```markdown
---
disable-model-invocation: true
---
Follow checklist.md to deploy the project.
```

Claude can no longer invoke the skill on its own, and you run it by typing `/deploy`.

The opposite arrangement uses a different key. Setting `user-invocable: false` reserves the skill for Claude alone.

| Frontmatter | You can invoke | Claude can invoke on its own |
|---|---|---|
| neither key | yes | yes |
| `disable-model-invocation: true` | yes | no |
| `user-invocable: false` | no | yes |